**Cleaning up beta calls across Go, C# and PHP services**

*Years of accumulated beta headers here. I assume the Claude migration tool only knows the Python spelling?*

It handles the other SDKs too. `/claude-api migrate`, part of the `claude-api` skill, removes beta headers that the target model doesn't require, for example `effort-2025-11-24`, `fine-grained-tool-streaming-2025-05-14` and `interleaved-thinking-2025-05-14`. It also switches calls from the beta client back to the standard client:

```text
client.beta.messages.create()       → client.messages.create()
Go:   client.Beta.Messages.New()          → client.Messages.New()
Java: client.beta().messages().create()   → client.messages().create()
C#:   client.Beta.Messages.Create()       → client.Messages.Create()
PHP:  $client->beta->messages->create()   → $client->messages->create()
```

Note the condition on the headers: removal applies to those that the model you're migrating to doesn't require.